**Adding a header that a gateway requires to `ant` requests**

A proxy or gateway sitting between the `ant` CLI and the Claude API might demand an extra HTTP header. With the latest `ant` version, list such headers as `Name: value` pairs on separate lines in an environment variable:

```bash
ANTHROPIC_CUSTOM_HEADERS="X-Team: docs
X-Environment: staging" ant models list
```

To confirm that `X-Team` and `X-Environment` went out, repeat the command with the `--debug` flag. The variable that carries them is `ANTHROPIC_CUSTOM_HEADERS`.